**Q: Smallest working Python example that lets Claude search the web?**

Add the web search tool to the `tools` list of a Messages API request. It's a server tool, meaning Anthropic runs it for you. With the Anthropic Python SDK:

```python
import anthropic

client = anthropic.Anthropic()
response = client.messages.create(
    model="claude-opus-5-6",
    max_tokens=4096,
    tools=[{"type": "web_search_20260209", "name": "web_search"}],
    messages=[{"role": "user", "content": "What is the latest on the Mars rover?"}],
)
print(response.content)
```

The entry has two fields: `type` set to `web_search_20260209` and `name` set to `web_search`. You don't supply an `input_schema` or a search function here. Claude runs the search on Anthropic's infrastructure, and the cited results arrive in that same response, so this example needs only one request.